Three regional queries that do not depend on each other can be issued together from the Python that Claude runs in a code execution container. Tools permitting a code execution caller are exposed as async functions, and top-level `await` is available, so no wrapper function is needed. In programmatic tool calling on the Claude API, the call that runs them in parallel is `asyncio.gather`:

```python
results = await asyncio.gather(
    query_database({"sql": "<west sql>"}),
    query_database({"sql": "<east sql>"}),
    query_database({"sql": "<central sql>"}),
)
```